The agent toolset in Claude Managed Agents (beta) defaults to the permission policy `always_allow`, under which `bash` commands run without approval. This matters most in a cloud environment with `unrestricted` networking, where the `bash` tool can send any request. The agent can post data, submit forms, call APIs and run scripts that change data on external sites, and by default nothing pauses those requests. Setting the `bash` tool's permission policy to `always_ask` or `auto` is an option to consider for such an environment.